**Claude Code v2.1.283 and unconfirmed MCP changes**

Claude Code v2.1.283 is the version boundary for how three commands treat a change they can't confirm: `claude mcp add`, `claude mcp add-json`, and `claude mcp remove`. Before that version, they reported success even when the change to `~/.claude.json` couldn't be confirmed. From v2.1.283 on, a command for a `user`-scope or `local`-scope Model Context Protocol (MCP) server that can't read the file back says the server `may not have been saved` or `may not have been removed`.